Gareth built an internal reporting MCP server and added it to `managedMcpServers` in Claude Desktop on 3P, with Microsoft Entra ID handling sign-in. Pressing Connect ends in error `AADSTS9010010`, and he suspects a typo in his client ID.

The error concerns a different part of the request. By default, OAuth sign-in sends the URL that the MCP server publishes as the OAuth `resource` parameter, which ties the token to that server. Entra ID rejects the parameter with `AADSTS9010010` when that URL is not an Application ID URI in the tenant.

Gareth should therefore compare the server's published URL with his tenant's Application ID URIs. For identity providers that reject the parameter, `oauth.omitResource` stops the app from sending it. That option carries a risk, since `scope` alone then says which API the token is for, and it must name this server's app.